Up to 32 entries, at least one, each beginning with a slash but never ending in one, and none longer than 256 characters: those are the format rules for the paths you list when an allowed host of a Claude Tag authorization server connection also covers the token endpoint's host. No entry may overlap the folder that holds the token endpoint. When no allowed host covers the token endpoint's host, the list isn't needed. In federated agent access, this list is **Allowed API paths**.